A `send_email` call fails because the address Claude supplied has no domain. The application running the tool could stay silent or return a generic failure, but neither tells Claude what went wrong. Replying "The recipient address is missing a domain after the @ sign" supplies the detail Claude needs in order to adapt. In tool use with the Claude API, returning informative error messages of this kind is what handling errors gracefully means.